A region can have a failed validation attempt behind it while its customer-managed encryption key for Claude on Google Cloud's Agent Platform is still `pending`. The Claude API's beta Get Google-Managed Data Controls endpoint gives the reason for the most recent failed attempt as a string, or `null` if none of the attempts has failed. That value is `error`, found in the region's entry of the `cmek` control's `status` map.